`ClaudeLanguageModel` is the entry point of Claude for Foundation Models, the beta Swift package for Apple's Foundation Models framework. You create one with a model name and a credential, give it to `LanguageModelSession`, await `respond(to:)`, and read the reply from `response.content`.

```swift
import FoundationModels
import ClaudeForFoundationModels

let model = ClaudeLanguageModel(
  name: .sonnet5,
  auth: .apiKey(ProcessInfo.processInfo.environment["ANTHROPIC_API_KEY"] ?? "")
)

let session = LanguageModelSession(model: model)
let response = try await session.respond(to: "Plan a 4-day trip to Buenos Aires.")
print(response.content)
```